**Testing `preferredDisplayMode`**

`preferredDisplayMode` with the value `fullscreen`, which an MCP App's server sets in `_meta.ui` of the `ui://` resource, is tested by starting a new conversation and asking Claude to open the app. The expected result is that the view, the rendered instance of the app's UI, opens in the side panel and its `displayMode` is `fullscreen`. This assumes that the side panel is present, as it isn't available in every organization or conversation.